Two features sit on the roadmap of a property-management app. One is an agent that handles a move-out from start to finish, scheduling cleaners and updating the listing. The other tags thousands of tenant messages as plumbing, noise or billing the moment they arrive. Hana has no usage data yet and needs a first model for each.

For the move-out agent, the suggested starting point on Claude Platform, as for most agent workloads, is the newest Claude Opus model at its default effort level. She should then measure it on her own move-out tasks, in cost per completed task.

The tagger belongs at the low-cost end. Claude Haiku 5.5 suits work that is high-volume and latency-sensitive and whose outputs can be checked, and a tag from a fixed list is easy to verify.